The finance and legal teams at a furniture retailer keep asking for ready-made Claude tooling, and nobody has time to build any. Their Owner on the Claude Team plan can add Anthropic-built marketplaces, which are built-in collections of plugins for functions such as legal and finance, available to Team and Enterprise organizations with Cowork and Skills enabled. The steps:

1. Go to Organization settings > Plugins & skills and click the "Marketplaces" tab.
2. Click "Add," then select "Add marketplace."
3. Select "Browse Anthropic sources."
4. Click "Add" on each marketplace that should appear for everyone in the organization.

Anthropic-built marketplaces display readable names, such as "Knowledge Work," rather than the underlying repository slug, so the Owner should look for them by those names.